**With limited networking on a Claude API environment, do I have to add PyPI and npm to my host list one by one?**

A single flag covers them. In a `cloud` environment whose `networking` type is `limited`, `allow_package_managers` permits outbound access to public package registries such as PyPI and npm, beyond the domains named in `allowed_hosts`. When you create the environment with the beta endpoint `POST /v1/environments`, the flag defaults to `false`, so you have to turn it on yourself. It must be `true` whenever the config also specifies `packages`, the lists of packages to install.

```json
{
  "type": "cloud",
  "networking": {"type": "limited", "allow_package_managers": true},
  "packages": {"npm": ["typescript"]}
}
```